Picture a trigger record whose `session_id` is `null` and whose `error.message` reports that environment `env_01abc` is archived. In Claude Managed Agents (beta), that is a failed deployment run: a scheduled deployment tried to start an agent session and the creation was rejected. The category of the rejection here is `environment_archived_error`. Other failed runs can show values such as `agent_archived_error` or `session_rate_limited_error`. The field that holds this reason is `error.type`.